**Annotated outline: a blank latency report with fill-in prompts**

Copy this outline when writing up a measured latency search, in which many changes to a Claude API workload are weighed on an eval. The frame is the latency-optimization guide's "What to hand back" skeleton. The prompts below cover what a measured search puts into it and the two sections it adds.

**Under the results**

> Insert a plot or table covering every configuration that ran.

A configuration is a single mix of model, effort and thinking.

**As what was tried**

> Insert the options table, one row per lever.

Check the money reasons on "not tried" rows:

> Was the lever blocked by the cost limit per task? Write "above your cost limit" and give its price.
> Did the budget for measuring not stretch to it? Write "out of budget".
> Was the limit the default, with none named by the user? Add that no extra cost was agreed.

The first two prompts refer to different amounts, so the reasons cannot be swapped.

**Added section: the rules written beforehand**

> List the decision rules as they were written down in advance.
> Budget approved: ____
> Spent: ____

**Added section: combinations by configurations**

> What did the first pass drop?
> On what number was each one dropped?
> What was left out?

Combinations are sets of changes switched on together and tried on the best configurations. A pass is one interleaved run of configurations over the same tasks, with the current setup included as the baseline.